**Anthropic's trusted list for Claude Code cloud sessions**

Anthropic's trusted list is the default set of destinations that Claude Code cloud sessions can connect to. It covers package registries, GitHub and cloud SDKs. As an alternative, a session uses the network access that organization Owners set on each shared environment, a cloud environment whose settings members can't change. Anthropic's enterprise guide to securing coding agents (November 23, 2026) notes an exception: that setting does not limit connector traffic, GitHub traffic or Anthropic API traffic.